**Decision guide: which addresses will Claude.ai use for an MCP server's OAuth?**

Effective January 8, 2026, Claude.ai stopped attempting path-aware authorization server metadata (`auth_server_metadata`) discovery for Model Context Protocol (MCP) servers that lack Protected Resource Metadata (PRM), according to a draft deprecation announcement in Anthropic's anthropics/claude-ai-mcp GitHub repository. PRM lets a server return an `authorization_servers` value, and the addresses Claude.ai uses depend on what it returns.

**Does PRM return an authorization server with a path?** For the example `https://auth.example.com/oauth/tenant42`, three URLs apply. First comes `https://auth.example.com/.well-known/oauth-authorization-server/oauth/tenant42`, second `https://auth.example.com/.well-known/openid-configuration/oauth/tenant42`, and third `https://auth.example.com/oauth/tenant42/.well-known/openid-configuration`.

**Does PRM return a root-level authorization server?** For the example `https://auth.example.com/`, there are two URLs: `https://auth.example.com/.well-known/oauth-authorization-server`, followed by `https://auth.example.com/.well-known/openid-configuration`.

**Is there no PRM at all?** Claude.ai uses root-based discovery at `/.well-known/oauth-authorization-server` and nothing path-aware.

**Did root-based discovery fail too?** For a server without PRM, the client then turns to the default endpoint conventions from the 2025-03-26 MCP authorization specification: `/authorize` for authorization, `/token` for tokens and `/register` for registration. They are resolved against the server's origin, not its path. A server at `https://mcp.example.com/v1/mcp` therefore gets `https://mcp.example.com/authorize` as its authorization endpoint, `https://mcp.example.com/token` for tokens and `https://mcp.example.com/register` for registration.